**Seeing the start of domain capture in a Claude Enterprise organization**

The moment domain capture is initiated for an organization leaves an entry in Claude's audit logs, which only Enterprise organizations have. That entry comes with neither listed event info fields nor an entity type. General columns still apply: `created_at` shows when the log was written, and `actor_info` describes the actor if that information is available. The event, whose date added is 2024-09-04, is named `org_domain_add_initiated`.